`workspaces` is the body parameter of the Claude API's Update a Telemetry Destination endpoint that sets a destination's new workspace scope, meaning which workspaces' OpenTelemetry spans it covers. It takes the same form as on create and can't be `null`. While the destination's list has more than 750 workspaces, the API refuses an update that changes the scope's type or that sends `workspace_ids`.